**What turns on profile reading in srt for Windows**

Whether sandboxed commands can read per-user tool directories on Windows (alpha) depends on one thing in Anthropic Sandbox Runtime: a read grant for the user profile being recorded. Starting a session with `initialize()` will not create that grant when it is missing. If the install skipped it, or `profile forget` later removed it, sessions still run and behave as though the feature did not exist. To see which state applies, call `SandboxManager.getWindowsProfileRead()`, whose answer is `'absent'` with no grant and `'granted'` with a current one.